**Decision Guide: Does the Arca Life Sciences Plugin Fit the Task?**

Arca Life Sciences, listed in the Claude marketplace as Arca FDA, Trials & PubMed, searches public regulatory, clinical and scientific records. These questions help decide whether it suits a given job.

**Is the record public FDA material?** If so, the plugin is a candidate. Its FDA coverage includes openFDA, Drugs@FDA, FDA approvals and drug approvals, FDA warning letters, complete response letters (CRL), Form 483, FDA inspections, import refusals and enforcement reports.

**Does the task depend on something that is not public?** Then the plugin cannot help. Private documents, patient data and non-public FDA correspondence are all outside its reach.

**Does something need to be filed?** The plugin is read-only, and it cannot file reports or submissions. That step has to happen elsewhere.

**Must the search be exhaustive?** Caution applies here. The plugin searches the records that Arca mirrors, and its listing states that this is not complete coverage of every database. An empty result therefore does not prove that no such record exists.

**Does the search rely on a particular filter?** Filters differ from one source to another, so a filter available for one may be absent for the next. Where metadata is missing, the plugin reports that.

**Is the goal medical advice?** What the plugin returns is research material and is not medical advice.

**Is cost or sign-up a barrier?** It is not. The plugin is free, and no Arca account or API key is required.